**How do I hand the environment key to a Claude Managed Agents sandbox install on Kubernetes? Does every sandbox pod get a copy?**

The key goes into one Kubernetes Secret along with the environment's id and the base URL, and the dispatcher is the only pod that mounts that Secret. Sandbox pods do not mount it. Create it in the namespace of the `cma-sandboxes` chart:

```sh
kubectl -n cma create secret generic cma-environment \
  --from-literal=ANTHROPIC_ENVIRONMENT_KEY="$KEY" \
  --from-literal=ANTHROPIC_ENVIRONMENT_ID="$ENV_ID" \
  --from-literal=ANTHROPIC_BASE_URL="https://api.anthropic.com"
```

Here `$KEY` is the environment key that the Console issues and `$ENV_ID` is the id of your self-hosted environment. Set `ANTHROPIC_BASE_URL` to `https://api.anthropic.com` or to your custom base URL. That value decides where the dispatcher sends the key, so limit who can change the Secret as tightly as who can read it.